A contracts manager at a manufacturer receives a supplier's agreement late in the week. Her worry is that somewhere in its clauses the supplier has departed from the usual wording, and she has limited time to decide which points to push back on first.

Legora's Claude Marketplace listing describes a contract review capability for this kind of task. Legora, a legal work platform powered by Claude, says users can "identify deviations from standard terms and get a prioritized list of issues to address." The first half addresses her fear of missing a changed clause, since the review looks for places where the contract differs from standard terms. The second half addresses her schedule: by Legora's account, the issues arrive in priority order, so she can start at the top of the list.